When output from Claude Sonnet 5.6 uses up the remaining room in the context window, the model stops and the Messages API response reports why. An application upgraded from Claude Sonnet 4 has to recognize that situation in the code that branches on stop reasons, next to values such as `end_turn` and `tool_use`. The value to add is `model_context_window_exceeded`.